**Starting a Python MCP client project on Windows**

To get an empty `client.py` inside an activated virtual environment, with the `mcp`, `anthropic` and `python-dotenv` packages installed, a Windows user runs these commands in PowerShell:

```powershell
uv init mcp-client
cd mcp-client
uv venv
.venv\Scripts\activate
uv add mcp anthropic python-dotenv
new-item client.py
```

A macOS or Linux user swaps the activation line for `source .venv/bin/activate` and the last line for `touch client.py`. Either route produces the `mcp-client` project that the Python track of the Model Context Protocol (MCP) tutorial "Build an MCP client" builds on.